Anthropic receives a JWT from the gateway of Claude Platform on AWS. That token is minted server-side, through the gateway's own call to `sts:GetWebIdentityToken` in AWS STS. Because every AWS account starts with this STS capability turned off, each account needs a one-time step to enable it. The setting in question is named outbound web identity federation.